The task primitive and its associated task ID were introduced to the Model Context Protocol (MCP) by SEP-1686, created on 2025-10-20. Under that design, the task ID is the handle used to query a task's state and its results. The ability to query has a time limit: it lasts up to a duration after the task has completed, and the server defines that duration. SEP-1686 records the experimental feature of the `2025-11-25` specification.